To keep a Zoom Phone integration compatible while the legacy call log interfaces are deprecated, the partner-built Zoom plugin for Claude advises settling on a standard set of storage fields. The compatibility strategy in the plugin's Zoom Phone migration notes, found in the anthropics/knowledge-work-plugins repository, names three of them:

```
call_id
call_history_uuid
call_element_id
```